To start getting vulnerability findings with proposed fixes, a Claude Enterprise organization has an admin switch the feature on in the admin console. Anthropic stated on April 30, 2026 that the public beta is open to all Claude Enterprise customers. The product that the admin turns on there is Claude Security, which scans codebases and drafts patches for the team to review.